# Troubleshooting: end-of-session counters stay empty on one-shot Claude Code runners

**Applies to:** Claude Code self-hosted environments (public beta, Team and Enterprise plans) whose runners use `--capacity 1` with the default `--drain-grace-sec 0`. This arrangement is called a one-shot environment. The runner is the process that executes Claude Code cloud sessions on your hosts.

**Symptom:** Sessions are running and finishing, yet Prometheus almost never shows an increment in `sessions_completed_total`, `sessions_failed_total` or `sessions_interrupted_total`. Meanwhile `sessions_started_total` does appear, but it rises and falls instead of accumulating.

**Cause:** A one-shot runner serves a single session and exits moments after that session ends. The three end-of-session counters, known as the terminal counters, increment only in that short gap before the process exits. With scrapes arriving every 15 to 60 seconds, the runner's series is usually gone before Prometheus sees the new value.

`sessions_started_total` behaves differently because it increments at spawn and remains visible for as long as the session lives. It shows up reliably, but on a one-shot environment you should read it as something close to "sessions currently running" and not as a cumulative total.

**What to do:**

1. Treat `claude_code_self_hosted_runner_sessions_failed_total` as best effort. Real crashes after spawn do increment it, but a one-shot scrape seldom catches them, so investigate any non-zero value you do see.
2. Apply `rate()` to the failure counter only on runners that outlive their sessions, meaning those started with `--drain-grace-sec` above `0`.
3. When you need to report how a particular session ended, use the `post-session` hook. The lifecycle counters are the wrong tool for per-session outcomes.